Creating a matter in Anthropic's litigation-legal plugin (claude-for-legal repository) does not make it the active one. Claude is instructed to leave the active matter alone and to ask whether the user wants to run `/litigation-legal:matter-workspace switch <slug>`. By the time of that question, the folder `matters/<slug>/` holds a `matter.md` built from the skill's template, a `history.md` containing one "Opened" entry, and a blank `notes.md`. These are the steps that follow intake in the `new <slug>` subcommand of the `matter-workspace` skill.